Working with outbound calling for an entire Zoom Phone account needs no site, user or common area ID in the path prefix. Exception rules are listed with `listAccountOutboundCallingExceptionRule` and added with `AddAccountOutboundCallingExceptionRule` at `/phone/outbound_calling/exception_rules`. One rule is changed with `UpdateAccountOutboundCallingExceptionRule` or removed with `deleteAccountOutboundCallingExceptionRule` at `/phone/outbound_calling/exception_rules/{exceptionRuleId}`. Countries and regions are read with `GetAccountOutboundCallingCountriesAndRegions` and changed with `UpdateAccountOutboundCallingCountriesOrRegions` at `/phone/outbound_calling/countries_regions`. Those six operations form the account level of the Zoom Phone API's Outbound Calling tag.